Roughly one minute after a retention change is applied, a self-hosted Claude Managed Agents server begins permanently removing session reviews and past checks made by risk detection. Switching the feature off doesn't halt that removal. A period below `672h` doesn't prevent it either: as long as the server offers risk detection and `risk_detection.serve` was left unset, deletion goes ahead with `672h` as the period. The setting that triggers this irreversible cleanup is `risk_detection.retention_age`.